**Agent Proxy and AWS hosts with no region**

Agent Proxy signs outbound AWS requests for Claude Tag custom connectors that use the **AWS SigV4** credential type. For hostnames that carry no region, it signs only S3 and a fixed set of services that includes IAM, STS, Route 53, CloudFront, and Organizations. `iam.amazonaws.com` and `sts.amazonaws.com` are two such hosts. A region-less hostname for any other service, for example `ec2.amazonaws.com`, can't be signed, and the request fails before reaching AWS.